**Q: I've been granted Claude access on Amazon Bedrock in one region. That should cover the Claude Code Base Action, shouldn't it?**

Not necessarily. With the Claude Code Base Action, Bedrock automatically uses cross-region inference profiles for certain models, and such a profile uses more than one AWS region. For those models, the action's README says you need to request access to the Claude models, and be granted it, in all regions that the inference profile uses. Approval in a single region therefore doesn't meet the requirement. The condition applies to models on a cross-region inference profile, and the README describes these only as "certain models".